**First prompt, own files, own tools**

Three questions come up for a person who is new to Claude: what it is able to do, how a first prompt should be written, and how a task can be set up with one's own files and tools. Claude Academy answers them together in a single starter resource. To find it, look for the title "Getting started with Claude" in the "Start here" group for Claude.